**Anthropic Rust SDK: two differences for EFS**

The Anthropic Rust SDK handles customer-owned storage requests for Enterprise Frontier Safeguards (EFS, in beta) much as the other SDKs do, apart from two points. Its Admin API methods have to be turned on with a Cargo feature:

```bash
cargo add anthropic --features admin
```

Its error text also leaves out the response body when the API refuses a request. To get the error code, call `error_code()` on the API error.